**How Claude reaches the iOS Simulator and other apps**

To work with the iOS Simulator from the Claude Code CLI, Claude goes through computer use. In Claude Code Desktop on macOS, the simulator has its own public beta pane that Claude drives directly, which leaves your screen free for you. A desktop session that needs screen control of some app lacking such a dedicated pane relies on the Desktop form of computer use.